Work that should be spread sensibly across a limit calls for a model that knows the limit exists. The Claude API provides this on supported models, behind a beta header: the model sees the budget and sets its pace accordingly. The feature is called task budgets. Two details shape how a developer picks a limit, namely what gets counted against it and the behavior when nothing is left, and both are defined at `https://platform.claude.com/docs/en/build-with-claude/task-budgets.md`.